**The "Temporarily Active Hooks" pattern**

"Temporarily Active Hooks" is a pattern in the `plugin-settings` skill of Anthropic's plugin-dev toolkit for Claude Code. A hook script exits early when its `.local.md` settings file is missing or when the file's `enabled` flag is not `true`. Its use case is enabling or disabling hooks without editing `hooks.json`, which requires a restart.

```bash
#!/bin/bash
STATE_FILE=".claude/security-scan.local.md"

if [[ ! -f "$STATE_FILE" ]]; then
  exit 0
fi

FRONTMATTER=$(sed -n '/^---$/,/^---$/{ /^---$/d; p; }' "$STATE_FILE")
ENABLED=$(echo "$FRONTMATTER" | grep '^enabled:' | sed 's/enabled: *//')

if [[ "$ENABLED" != "true" ]]; then
  exit 0  # Disabled
fi
```